After a round of AI pilots, a retailer's IT director finds that each department has its own approach, stuck users have nobody to ask, and no one is looking for the next application. He asks who should own all this.

The answer in Anthropic's Enterprise AI Transformation Guide is a center of excellence: a specialized team dedicated to sustaining and expanding AI capabilities. Step 3, "Scale impact," assigns such teams three jobs.

They develop best practices for implementation across functions, which ensures consistent approaches and knowledge sharing. They provide technical support and troubleshooting when users encounter challenges. They also systematically experiment with new use cases.

Those duties line up with the director's three complaints, so he could use them as the charter for the new team.